Some Claude API applications have no way at all to check whether an output is correct. A person reading a few real answers before and after a change can then approve quality-neutral changes (free wins), whose effect is measured in cost alone. The same quick review is not enough for changes that trade intelligence for cost. To compare effort settings anyway, run each task at each setting, omit pass rates, and place the outputs next to one another so the user can judge quality. That run is a cost-only effort sweep.